**I'm writing my first `gateway.yaml` for a Claude apps gateway. Do I have to configure timeouts, size caps and IP rules before it will run?**

You don't. Those settings live in four optional top-level blocks that tune the gateway's HTTP surface, and an omitted block takes its defaults, which suit most deployments:

- `access_control` allows or denies inbound client IP addresses.
- `limits` caps request sizes.
- `timeouts` sets how long to wait for an upstream's first byte.
- `rate_limits` sets per-IP limits on sign-in.

The required sections are different ones: `listen`, `oidc`, `session`, `store`, and `upstreams`. One default deserves attention, though. With both `access_control` lists empty, the gateway serves any client address, and only your network restricts who can reach it.